Inside the extracted archive for self-hosted Claude Managed Agents, `compose.config.yaml` sits beside `docker-compose.yml` and carries the server's settings for Docker Compose deployments. An edit takes effect once you restart the server from that same directory, and a status check should follow:

```bash
docker compose restart cma-server
docker compose ps cma-server
```

The second command must show `healthy`. It is needed because the restart succeeds even when the server can't start.